**I keep seeing things like `ref_2` in examples for Claude's browser use tool. Does Anthropic generate those IDs, or is that my job?**

That is your job. With `browser_toolset_20260801`, your executor (the code that runs Claude's calls) tags each element in the output of `read_page` and `find`:

```text
link "Getting started" [ref_2]
textbox "Search docs" [ref_3]
```

The executor also stores a mapping from every reference to its underlying node, using an accessibility-node ID, a saved selector, or something equivalent. Claude later hands a reference back, either as a target like `{"type": "ref", "ref": "ref_2"}` on a click, `hover`, `scroll_to`, `form_input`, or `file_upload` call, or as the `ref` parameter of `read_page` to read a subtree. You look up the node and act on it.